**Q: Pricing candidate configs in a Claude latency search: do I need a full eval run for each?**

No. In a measured latency search, which weighs many changes on an eval, a configuration is one combination of Claude model, effort level and thinking setting. Each one other than the baseline (your current setup) is priced from a small check that the Claude API accepts it: about twenty requests spread over your task types. Read those requests for three things only: acceptance, tokens and seconds. They are not a quality test.

With those figures, state which limit binds the plan, dollars or minutes. Then re-price as you go, using what each stage actually cost.